The `rubric` that `user.define_outcome` requires in Claude Managed Agents (beta) can be derived from a known-good artifact, meaning an existing example that already meets the standard. A rubric is Markdown with explicit, independently gradeable criteria, which a separate grader uses to score the agent's work. The method has two steps: have Claude analyze the artifact, then turn that analysis into the rubric. The finished text is sent inline as `{type: "text", content}` or referenced as `{type: "file", file_id}`.